# How to put a TLS terminator in front of a self-hosted Agent Proxy

In Claude Code's self-hosted environments, runners and their sessions connect to the self-hosted Agent Proxy as they would to an HTTPS proxy. A load balancer or another proxy can terminate TLS in front of it. These steps cover that arrangement.

1. **Declare the terminator.** Set `SELF_HOSTED_AGENT_PROXY_TLS_TERMINATED_IN_FRONT=true`. The default is `false`.

2. **Remove the proxy's certificate settings.** Behind a terminator, the proxy holds no certificate or key of its own. Delete `SELF_HOSTED_AGENT_PROXY_TLS_CERT_FILE` and `SELF_HOSTED_AGENT_PROXY_TLS_KEY_FILE` from the unit or pod spec. If they remain, the proxy refuses to start.

3. **Protect the unencrypted hop.** Traffic from the terminator to the proxy's listener is plain HTTP. It carries the credentials of runners and sessions, including the secret that a runner starts with. Keep this hop on loopback, or on a private network that nothing except the terminator can reach.

4. **Swap the certificates.** Wherever setup checks or installs `tls.crt` or `serving-ca.crt`, use the terminator's certificate and the certificate authority (CA) that signs it. That certificate must still name the host that runners use. When the terminator's CA is public, runners need no addition to their system CA bundle for it. The interception CA, which the proxy uses to sign a certificate for each host that a session reaches, stays the same.

5. **Apply the inbound rule to the terminator.** Accept connections to it only from your runners, and block every other client. Leave outbound open, because Claude Tag bundles decide which hosts sessions reach beyond the Anthropic hosts allowed by default.

6. **Restart the proxy**, which reads its environment variables when it starts.